**Does the way I split my eval cases change how I report the final hill-climbing result?**

It does. With the usual train/test split, the headline for a Claude-powered app is the test-score delta, baseline versus winner, taken from the per-round runs. Two setups differ:

- **No split.** Report the delta over the whole eval set and label it **directional**, since the cases you scored on are the same ones you tuned on.
- **Optional three-way split.** The test slice has been held back during the loop. Run it once the loop ends, on exactly two versions: the baseline and the winner. The other variants are not run on it.